Deciding what to do about a cluster of high-risk detections on a worksite involves retrieving the events and checking them against the company's documentation. Claude performs those steps over MCP server connections to the site data, according to Anthropic's case study, which names no model version. Safety managers may also ask outright where their highest-risk activities across all sites are. Both paths run through Presien's /loop platform.